**Accounts are set up, but the house style is missing**

Kwame leads a customer support team. The organization Owner finished giving Claude its accounts in Slack and the ticketing tool, yet Kwame still retypes the same reminder about reply format every time he tags Claude in the support channel. He wonders whether the account setup missed a step.

It didn't, because Claude Tag separates two things. Its agent identity is the set of accounts it acts under in channels: the Claude app in Slack, the Claude GitHub App on GitHub, and a service account in every other connected tool. How Claude behaves in channels is configured separately, through custom instructions (its standing instructions), plugins, and channel memory.

Kwame's recurring reminder about format belongs in custom instructions. Revisiting the provisioned service accounts is the wrong place to look for it.